**Q: We run Claude Managed Agents on a self-hosted environment with `ant beta:worker`, and our attached memory stores never show up. What's wrong?**

The `ant beta:worker` CLI worker does not mount memory stores. The Python, TypeScript or Go SDK worker does: it downloads each store to its `mount_path` and syncs changes back on an interval.

Self-hosted sessions do support memory stores, the collections of text documents that persist across sessions, and they are the only resource type such sessions accept. One platform exception applies: memory stores on self-hosted environments are not available on Claude Platform on AWS.